An Enterprise organization that wants Claude Docs before October 15, 2026 needs an owner to act, because that date is when the feature turns on by default for Enterprise plans. The control that owners use for this is under Organization settings > Artifacts. On Free, Pro, Max, Ultra, and Team plans no such step is needed, since Claude Docs is already on by default there.